Turning queried TRES Finance swap data into a reprice plan is split between two Python files. The work of parsing MCP JSON, filtering, previewing, and writing out the plan plus the mutations falls to the primary entry point, `scripts/orchestrate_reprice.py`. The ASC 845 calculation itself lives in the core engine, `scripts/reprice_swaps.py`, which the first script imports and which also runs on its own for lower-level repricing without orchestration. Both files ship with the tres-asc845-swap-reprice-skill in the TRES Finance plugin for Claude Code.